**Q: I wrapped `query()` in a try/catch, so I'll get an exception if one of my MCP servers is down. Why has it never fired?**

Because an MCP (Model Context Protocol) server that fails to connect doesn't make the Claude Agent SDK's `query()` throw in TypeScript or raise in Python. A try/catch or try/except won't detect it. The status check on the init message does, since Claude Code reports each server's status there:

```typescript
if (message.type === "system" && message.subtype === "init") {
  const unavailableServers = message.mcp_servers.filter(
    (s) => s.status === "failed" || s.status === "needs-auth"
  );
  if (unavailableServers.length > 0) {
    console.warn("Unavailable MCP servers:", unavailableServers);
  }
}
```

Place that TypeScript check inside your message loop, and recheck any server that is still `"pending"` later.